The Schedule of Activities in the clinical-trial-protocol skill (Anthropic's anthropics/healthcare repository) groups its rows into ten lettered categories, each with a row count: A Administrative (3-5), B Intervention (1-2), C Concomitant Meds (1, continuous), D Clinical Assessments (5-8), E Laboratory (3-6), F Imaging/Diagnostics (2-4), G Efficacy (2-4), H Safety (2-3), I PROs, meaning patient-reported outcomes (1-2, if applicable), and J Special Procedures (0-3), such as biospecimen collection and pharmacokinetic (PK) sampling.